The network requirements for a Claude Code self-hosted environment list the hosts that the runner, and the session children it spawns, reach through outbound connections. A runner is the process you deploy inside your network to run cloud sessions. Restrict session-container egress to the listed hosts and to the specific internal services that sessions need. When the runners sit behind a self-hosted Agent Proxy, narrow egress further, down to the runner egress rule. The feature is in public beta on Team and Enterprise plans.